A database restore in self-hosted Claude Managed Agents replaces the deployment's database with a backup and then starts the release that the backup came from. Operators need it when they roll back an upgrade and the old release refuses the database that the newer release migrated. The procedure also works without any change of release. In that situation, the words "old" and "new" in the restore steps both refer to the single release that the deployment runs.